**Claude picks a skill by matching keywords from my prompt against the skill's description, right?**

No. Anthropic's guide "How to create Skills" (November 19, 2025) states directly that skill triggering isn't keyword matching. Triggering is Claude's decision to call on a skill, which is a set of custom instructions in a `SKILL.md` file. According to the guide, Claude evaluates each skill's description against your request to determine whether the skill is relevant, and it understands semantic relationships while doing so. The wording of the description still matters, though: the guide warns that vague descriptions reduce triggering accuracy. Its example of a weak description is "This skill helps with PDFs and documents."